How should a local database mirror the instruction bundles uploaded for an agent? The developer of a board-game rules assistant started with one flat table, and it broke once a single game's bundle had several revisions.

The bundles are skills, the instruction packages attached to Claude Managed Agents agents, and Claude Platform's Skills API arranges them in two levels. Skills are the upper level, and versions are nested under the skill they belong to:

```
/v1/skills
/v1/skills/{id}
/v1/skills/{id}/versions
/v1/skills/{id}/versions/{version}
```

The first two paths cover the skill collection and one skill. The last two cover one skill's versions and a single version. A parent table keyed by skill ID, plus a child table keyed by skill ID and version, matches this shape, because every version path runs through its skill's `{id}`.